`done` is a field in the payload of `caption-message`, the event through which the Zoom Video SDK for Web delivers transcription text. When it is true, the text is a final transcription and should be displayed permanently. When it is false, the text is an interim result and should be updated in place. The Zoom plugin's transcription guide branches on it and calls a different display function for each case.

```javascript
client.on('caption-message', (payload) => {
  const { text, displayName, done } = payload;

  if (done) {
    // Final transcription - display permanently
    addFinalTranscription(displayName, text);
  } else {
    // Interim result - update in place
    updateInterimTranscription(displayName, text);
  }
});
```